The version strategy in `marketplace-considerations.md`, part of the plugin-dev plugin's command-development skill in anthropics/claude-plugins-official, sorts updates to a distributed Claude Code slash command into three kinds according to which digit of the version number changes, and attaches duties to each.

```markdown
Major (X.0.0): Breaking changes
- Document all breaking changes
- Provide migration guide
- Support old version briefly

Minor (x.Y.0): New features
- Backward compatible
- Announce new features
- Update examples

Patch (x.y.Z): Bug fixes
- No user-facing changes
- Update changelog
- Security fixes prioritized
```